"24/7 availability requirement" and "rapid scaling during peak periods" are the two staffing-related indicators that Anthropic's customer support agent guide gives for automating portions of support with an LLM (large language model) such as Claude. Under the first, Claude supports customers at all hours without fatigue, while continuous human staffing can be costly and challenging. Under the second, Claude takes on sudden increases in query volume with no need to hire and train additional staff.